`retry-after` is the response header that sets the minimum wait after a ramp limit 429 from the Claude API. A ramp limit caps how fast an organization's token usage on a model can grow. The header's value is a number of seconds, and a retry shouldn't go out until at least that long has passed. Scheduled or bulk jobs should also start at a low rate and spread their requests evenly, rather than sending everything at once.